Publishing someone else's private information without explicit permission is unacceptable in Anthropic's Claude for Legal project, and so is harassment, whether public or private. The same holds for intimidation or discrimination in any form, trolling, insulting or derogatory comments, and personal or political attacks. Conduct outside these named cases is also ruled out if it could reasonably be considered inappropriate in a professional setting. These items make up the "Unacceptable behavior" list in `CODE_OF_CONDUCT.md` of the GitHub repository anthropics/claude-for-legal.